**`price_bearing_fields` in commerce-agents**

`price_bearing_fields` is a setting on the merchant config in Anthropic's commerce-agents repository. It is where a deployment adds the name of its price field when the domain calls that field something else, such as a nightly rate or a fare. The backends guide, `docs/backends.md`, warns that if the name is not added there, the merchant agent's price cap is not checked for that field.